**How do I get permission to deploy Claude Managed Agents myself?**

Suppose a platform engineer wants to operate Claude Managed Agents as a deployment of their own, either in a Kubernetes cluster or as a Docker Compose stack. That offering is called self-hosted Claude Managed Agents. The first step is a conversation: the engineer contacts the company's Anthropic account team and asks for access to it.